For public company valuation, the Pitch Agent plugin on the Claude marketplace offers a component that builds a comparable company analysis in Excel/spreadsheet format. Operating metrics, valuation multiples and statistical benchmarking all go into the analysis, which the plugin's own listing describes as institutional-grade. Among the components included in Pitch Agent, the one that does this work is `comps-analysis`.